`office_metrics` holds the per-surface breakdown for a Get Connector Usage row whose `product` is `office_agent` (`GET /v1/organizations/analytics/connectors`, Claude Enterprise plan). It has four entries, `excel`, `outlook`, `powerpoint` and `word`, and each carries a `distinct_session_connector_used_count`, the number of distinct Office Agent sessions in which the connector was used.

```json
"office_metrics": {
  "excel": { "distinct_session_connector_used_count": 0 },
  "outlook": { "distinct_session_connector_used_count": 0 },
  "powerpoint": { "distinct_session_connector_used_count": 0 },
  "word": { "distinct_session_connector_used_count": 0 }
}
```